The timings in the binder-gauntlet step catalogue (`steps.md`, anthropics/life-sciences) are orders of magnitude, not promises. They describe a first run that picks about thirty designs from a few hundred candidate binders of 50–120 residues against a single domain, on one data-centre GPU with 40 GB of memory or more. Actual times depend on the tool, the build, the GPU and the lengths, so the catalogue tells users to time their own first small batch and plan from that rather than from its figures.